A hospital system's Owner is tired of handling every request to add Claude to another Slack channel and wants to delegate. On an Enterprise plan, Claude Tag, Claude working in Slack channels, lets her give a member's custom role the `Claude Tag Admin` permission, making that person a Claude Tag admin. The permission carries real weight where protected health information (PHI) may be present. Per-scope enable switches, which turn Claude Tag on or off for one workspace or channel, are an Enterprise capability, and a Claude Tag admin can change them. The admin can also change `Enable Claude Tag in Slack`, the switch that a PHI allowlist keeps off. She should therefore grant `Claude Tag Admin` only to people she trusts to approve a channel as PHI-free.